# Comparison: Two Ways `smb-onboard` Arrives at a Recipe

The onboarding checklist of `smb-onboard`, a skill in Anthropic's Small Business plugin, points to a prove-value recipe (a first real run) in two places. The connector priority matrix is keyed by the owner's primary headache. The recipe selection list has six numbered rungs keyed by the category of connector.

**Ledgers and payments.** In the matrix, cash flow or invoicing trouble links an accounting ledger, then payments or point of sale, with `cash-flow-snapshot`. Rung 1 gives that recipe to any ledger, payments or point-of-sale connector.

**CRM.** Customer follow-up links CRM, then mail, with `lead-triage`, the growth quick-win. Rung 2 assigns it to any CRM; it ranks open leads, recommends today's callbacks and writes nothing back.

**Storefronts.** Selling online or stock trouble links a storefront or point of sale holding orders and stock, then a ledger, with `inventory-planner`. Rung 3 matches, but sends a payments-only connector lacking stock data to rung 1.

**Mail.** Two matrix rows start with mail. Hiring or job posts adds calendar and uses `job-post-builder`, while a general or unsure owner adds a ledger and gets `cash-flow-snapshot`. Rung 4 names neither: a mail connector searches unread invoice-related emails and surfaces the top 3.

**Calendar.** Scheduling overload links calendar, then mail, with `business-pulse`, which is also the recipe on rung 5.

**Desktop.** Staying organized begins with Desktop folder setup, then mail, with a Desktop folder structure demo. Rung 6, for Desktop only, walks through folder setup and creates the recommended structure.